Zain Lakhani, Chief AI Officer of the product analytics company Pendo, said in a Q&A with Anthropic that over 90% of Pendo customers who use its MCP and skills are using them inside Claude Code. The share refers to customers who use the MCP and skills, not to all Pendo customers. Lakhani added that Pendo found skills to be really important, because without them one is guessing how to use the MCP effectively.